An operations analyst at a logistics firm needs two things for a weekly report: a roster of everyone who belongs to the company's Claude organization, and a way to look up one particular colleague afterward. The Claude platform's beta organization Users API covers each need with a `GET` request.

For the full roster, the analyst calls List Users, which lists the organization's members:

```
GET /v1/organizations/users
```

To look at one person, the analyst calls Get User, which retrieves a member of the organization by user ID:

```
GET /v1/organizations/users/{user_id}
```

The difference lies in the path. Without an ID, the request lists the members. With the colleague's user ID in place of `{user_id}`, it retrieves that one member.